A marketing operations manager named Henrik wrote one instruction file that teaches Claude the company's tone of voice. IT dropped it into a new folder of its own on every laptop and relaunched Claude Desktop on 3P, and nothing appeared on the **Plugins** page.

The file is a skill (`SKILL.md`), and it was placed in the organization plugins directory (`org-plugins/`) without a manifest. Claude Desktop ignores a folder there that has no `.claude-plugin/plugin.json`. The one exception is a folder whose top-level `SKILL.md` declares `agents` or `mcpServers` in its frontmatter, which Henrik's file doesn't do.

To distribute a single skill, place it under `skills/<name>/SKILL.md` in a plugin that has a `plugin.json`:

```text
org-plugins/
└── brand-voice/
    ├── .claude-plugin/
    │   └── plugin.json
    └── skills/
        └── tone-guide/
            └── SKILL.md
```